The quality bar in a measured latency search is the level of eval quality that a speed change to a Claude workload has to clear. It is the bar the user chose, or the default, and it is written down in advance with its number and a test. An example test is that the lower end of the interval over tasks is at or above the bar. The bar decides which changes are kept. It never decides which changes are tested.